**I'm in a hurry. Can the comps step of the initiating-coverage skill just show three peers and a median?**

No, that would fail the comparables quality checks in Task 3 (Valuation Analysis) of the initiating-coverage skill in anthropics/financial-services. The checks call for 5-10 comparable companies, and the reason each peer was chosen has to be documented so the selection is defensible. A median alone is also insufficient: the statistical summary must show the max, 75th percentile, median, 25th percentile and min, and that item is marked "MANDATORY". Any premium or discount applied to the target company needs specific factors behind it, and the data must be properly sourced with dates noted.